**Q: I want made-up test inputs that resemble what my app will really receive, and not just text on the right topic. What should I ask Claude to think about?**

Borrow the approach of the Claude Cookbook notebook on synthetic test data for prompt templates. Its meta-prompt, the instructions that ask Claude to produce a test case, has Claude note who will be responsible "in prod" for supplying each variable's value. The possibilities it raises are text written by a human end user, content downloaded from a website, and data extracted from a database. It also tells Claude to think about length, format and tone in addition to semantic content.

For a support bot template with `{{DOCUMENTS}}` and `{{QUESTION}}` placeholders, Claude is asked to consider the origin and style of each one individually while planning.